# What the intake for an AI impact assessment asks

The `aia-generation` skill, part of the AI Governance plugin in Anthropic's claude-for-legal repository, produces an AI impact assessment (AIA), a documented decision about whether an AI system is okay to deploy. Before any drafting, the skill has Claude run a conversational intake. Three groups of its questions concern control, failure and reach.

**Decisions and oversight.** Four questions establish who is in charge. Does the output trigger an action automatically, or does a human decide what to do with it? Where a human reviews, how often does that person actually change the output? Can affected people appeal or seek a correction? Is there a named owner accountable for the outputs? The second question carries a test of its own. The skill's position is that when the answer is "rarely", the human "isn't really reviewing; they're rubber-stamping."

**Accuracy and failure.** Here the intake asks for the known or estimated error rate and what testing has been done. It asks what happens when the system is wrong, meaning whether the error is surfaced, logged and corrected. It also asks whether bias testing has taken place and against which demographic groups.

**Deployment stage and scale.** The last group covers three items. Stage is one of four options: proposed and not yet built, in pilot, live in production, or live and scaled. Scale is roughly how many individuals are affected per month or year, together with how long the system has been running. History covers earlier assessments and any decisions that were challenged, appealed or reversed.